Lena, the only IT person at a language school, needs a public address so that teachers can reach the school's agents from claude.ai. While tidying the project, she nearly deletes a lockfile that looks like generated clutter.

The TypeScript MCP server for Claude Managed Agents (`managed-agents/mcp-server-typescript` in anthropics/claude-quickstarts) includes a `Dockerfile` for deploying its HTTP path to Fly, Railway, Render or Cloud Run. The HTTP path is the one claude.ai uses, as a custom connector with a deployed URL and a bearer token.

She should keep `bun.lock`. It is committed on purpose, because the Docker build installs from it with `--frozen-lockfile`. Before deploying, Lena also sets `ALLOWED_AGENT_IDS` to limit which agents the token reaches, and `ALLOWED_HOSTS` to the public hostname, since the server refuses to start on a `HOST` other than `127.0.0.1` without it.